Reusing request parameters after a Claude API call is simple in Rust when they are lent to the call. A conversation written with the beta Anthropic Rust SDK passes `&params`, then builds the next turn from that same value:

```rust
let reply = client.messages().create(&params).await?;
let params = params
    .add_message(reply)
    .add_message(MessageParam::user("Tell me more."));
```

A one-off request can hand the parameters over directly as `client.messages().create(params).await?`. Either form goes through the `create()` method.